**`claude --debug` for status line problems**

`claude --debug` logs diagnostic information about the Claude Code status line script, the command whose output fills the bar at the bottom of the interface. The script's stderr is logged on every status line invocation, while its exit code is logged on the first invocation in a session.

```bash
claude --debug
```

Another way to surface errors is to ask Claude to read your settings file and execute the `statusLine` command directly.